`-o custom-columns` shapes the output of the second of two commands that check a `runc` (standard container runtime) setup of self-hosted Claude Managed Agents on Kubernetes. Run a session beforehand so that a sandbox starts, and then run:

```bash
kubectl get runtimeclass runc
kubectl -n cma get pods -l anthropic.com/role=sandbox \
  -o custom-columns=NAME:.metadata.name,RUNTIME:.spec.runtimeClassName,NODE:.spec.nodeName
```

The first line lists the RuntimeClass called `runc`. The other command lists sandbox pods in the `cma` namespace, with columns for name, runtime class and node.